Three data types, Sealed Safety Data, Transcripts and Safety Cases, are encrypted differently in a customer-owned storage bucket when the Claude Platform workspace also has a customer-managed key (CMEK). For Sealed Safety Data, Anthropic encrypts the content under the CMEK before writing it, and your storage service then encrypts the stored object again under the bucket's key. Transcripts and Safety Cases have the bucket's key as their only encryption key. The CMEK is the key attached to the workspace, and it is separate from the bucket's key.